A user who switches from the third-party (3P) mode of Claude Desktop to the claude.ai sign-in mode won't find their 3P chats, tasks, projects, or memory there, and none of it is imported or uploaded, provided the migration to Claude Enterprise is off on that device. The separation isn't total: some settings files in the 3P application-data directory, including the chosen mode, are read and written by standard Claude Desktop. To keep 3P Code sessions out of its list and leave their folders undeleted, standard Claude Desktop also consults the records in `claude-code-sessions/`.